**Admin API scope: "most" organizations**

The Admin API of Claude Platform was the subject of a January 7, 2027 release note titled "Manage admins with the Admin API." The note reported that the API could now manage admins. Its scope carried a limit: the capability reached most Claude Console organizations, which left some organizations outside it. A team should not assume that its own organization was included.